`compared_bid_refs` and `not_responded` are two required lists of strings on the selection record in Anthropic's claude-for-manufacturing plugin, the record of a buyer's supplier choice. The first names every bid on screen when the decision was made. The second names suppliers with no bid at the time of the decision, and it is an empty list when every supplier responded. The supplier-bid contract's sample data shows both:

```yaml
compared_bid_refs:
  - SRC-2026-10-14-PN-4471-B-BO/VEND-5120/1
  - SRC-2026-10-14-PN-4471-B-BO/VEND-5133/1
  - SRC-2026-10-14-PN-4471-B-BO/VEND-5141/1
not_responded: []
```